**Four services, four models, one new feature**

A used-bookstore network runs agents on different models: `claude-haiku-5-5` for tagging, `claude-opus-4-7` for appraisals, `claude-sonnet-5` for blurbs and `claude-opus-4-5-20251101` for an old importer. The developer wants each to launch big multi-helper jobs and fears a forced migration.

Such jobs are workflow runs in Claude Managed Agents (beta), executions of a program that an agent writes to run many agents. The supported Opus, Sonnet and Haiku models are:

- **Opus:** `claude-opus-5-6`, `claude-opus-5-5`, `claude-opus-5`, `claude-opus-4-8`, `claude-opus-4-7`, `claude-opus-4-6`, `claude-opus-4-5-20251101`
- **Sonnet:** `claude-sonnet-5-6`, `claude-sonnet-5-5`, `claude-sonnet-5`, `claude-sonnet-4-6`
- **Haiku:** `claude-haiku-5-5`, `claude-haiku-4-5-20251001`

All four of the network's models appear, so none must change for this feature.